**Legacy ZDR: the one exception for the MCP connector**

Legacy ZDR figures in the only exception to a general rule. The MCP connector, the beta feature that connects Claude Managed Agents to Model Context Protocol (MCP) servers, is not eligible for ZDR (zero data retention), except for self-hosted Managed Agents under Legacy ZDR. Sessions in Claude Managed Agents are stateful resources, and their transcripts persist until you delete them.